How much should Claude reason for a given task? That question is presented as a new decision for developers, one that arises from adaptive thinking and effort controls. The framing belongs to the description of a Code with Claude session, which names those two capabilities as the reason developers now face the choice. The session in question is titled "The Thinking Lever".